One admin setting permanently starts a record of Anthropic personnel access to covered data in a workspace. On Claude Models on Google Cloud (Anthropic managed), that record is Access Transparency, and an Organization Admin triggers it by disabling Anthropic Human Review for the workspace. Accepting the beta Enterprise Frontier Safeguards terms enables the admin to do so. Check the workspace first, as Access Transparency has no off switch afterward.